**Do my old message helpers still work once I add tools?**

*I've got little Python functions, `add_user_message` and `add_assistant_message`, that build my Claude conversation history. They've only ever handled plain text. Any changes needed?*

Yes, update them. Helpers that support only single text blocks have to handle multi-block content once Claude is using tools, because an assistant message can then hold a text block and a tool use block, which carries Claude's instructions about which tool to call. For a response that uses tools, `add_assistant_message` should store the complete content in place of extracted text:

```python
messages.append({
    "role": "assistant",
    "content": response.content
})
```

Claude doesn't store conversation history, so whatever your helpers drop is absent from later Messages API calls.